**Following a row's link to the trace file**

A reviewer looking at eval results for a Claude-powered app sees a row for each case, and each row links out to a trace file. Opening two or three of those files and reading the exchanges is the way to verify the grades. If a case produced an HTML page or took an image as input, the reviewer relies on paths listed in the handover message to find it. This arrangement describes the lite version of the build-eval `report.html`.